**Chat Files tag, Zoom Team Chat API**

Chat Files is a tag (a named group of operations) in the Zoom Team Chat API, and it holds four operations. Two act on an existing file by its ID: getting file info and deleting the file. The other two are POST calls under a user's path: uploading a chat file and sending a chat file. The Zoom plugin in anthropics/knowledge-work-plugins lists them in `team-chat.md`, under the base URL `https://api.zoom.us/v2`.

```
GET    /chat/files/{fileId}                 getFileInfo
DELETE /chat/files/{fileId}                 deleteChatFile
POST   /chat/users/{userId}/files           uploadAChatFile
POST   /chat/users/{userId}/messages/files  sendChatFile
```